In the Anthropic Python SDK, `@beta_async_tool` takes the place of `@beta_tool` whenever the async client is used with the tool runner, the beta helper that runs the tools Claude calls. The decorated function must also be declared with `async def`.

```python
@beta_async_tool
async def calculate_sum(a: int, b: int) -> str:
    """Add two numbers together.

    Args:
        a: First number
        b: Second number
    """
    return str(a + b)
```